Rising Academies built its Claude-based education tools around basic smartphones and WhatsApp. By the organization's own account, conventional edtech (educational technology) that requires laptops and reliable high-speed internet reaches less than 5% of students in its service regions. Chief Technology Officer Shabnam Aggarwal said the approach "meets families where they are" because it uses technology that is already integrated into their daily lives.